`agents.get` and `agents.list` are the two read-only IAM permissions for agents on Claude Models on Google Cloud (Anthropic managed). The first authorizes `GET /v1/agents/{agent_id}` and also `GET /v1/agents/{agent_id}/versions`, so it covers a single agent along with that agent's versions. The second authorizes `GET /v1/agents`. Every predefined Google Cloud IAM role for the service includes both permissions: `roles/claude.admin`, `roles/claude.user` and `roles/claude.viewer`.